**How do I block Code Mode for our users in Claude Desktop on 3P? And does the change reach sessions people already have running on remote hosts?**

Add `REPL` to `disabledBuiltinTools`, the key that removes tools, in your Claude Desktop on third-party (3P) configuration. That keeps Code Mode off. Code Mode is the experimental Claude Code feature in which Claude writes scripts that call its tools, and users otherwise enable it themselves in their Claude Code `settings.json` file on supported setups.

Don't count on the change ending every existing remote session's use of it. A session already running in Code Mode on an SSH host can stay in Code Mode until the user archives or deletes that session.